**Q: The clinical trials MCP server is an optional extra for the clinical-trial-protocol-skill, isn't it? I was hoping to skip setting it up.**

It isn't optional. Anthropic's clinical-trial-protocol-skill lists the clinical trials MCP server as a required prerequisite. This server supplies the tools `search_clinical_trials`, for finding trials, and `get_trial_details`, for retrieving the details of a specific trial. There are two ways to install it: drag and drop its `.mcpb` file into Claude Desktop, or configure it manually in Claude Desktop settings. Verification is built into the workflow. Step 1 of the skill, the step that researches similar trials, FDA guidance and published protocols, automatically tests MCP connectivity at startup.